Seeing which members, RBAC groups or product surfaces account for a skill's usage calls for grouped rows. Each such row adds fields holding the dimension values that were requested, and paging works with the `next_page` cursor just as it does without grouping. In the Claude API, a Claude Enterprise organization asks for this on the beta endpoint `GET /v1/organizations/analytics/skills` (`read:analytics` scope) by sending `group_by[]` with `user_id`, `rbac_group_id` or `product`. Any other dimension is rejected with 400, and the limit is 100 entries.